**The example system in the orchestrator-workers recipe**

The Claude Cookbook orchestrator-workers recipe, published on December 19, 2024, builds a Python system around marketing copy. Its input is a product description request. The system analyzes which types of marketing copy would be valuable, dynamically writes specialized task descriptions for its worker LLMs, produces several content variations optimized for different audiences, and returns the coordinated results from all workers.